Managed Agents has no listing for interleaved thinking (reasoning between tool calls) on three platforms: Microsoft Foundry (hosted on Anthropic), Microsoft Foundry (hosted on Azure) and Claude Models on Google Cloud (Google managed). On each of them the feature appears for the Messages API alone. The Claude API, by contrast, lists interleaved thinking for Managed Agents as well as for the Messages API.